**Q: Something odd keeps happening in my Zoom Contact Center web app: the data saved for one engagement gets replaced by data from another. What should I be looking for in my code?**

A: Look at how your state is keyed. The Zoom plugin, a partner-built Claude plugin in Anthropic's knowledge-work-plugins repository, describes this problem in its Contact Center web troubleshooting guide under "Engagement Data Gets Overwritten." The cause it gives is state keyed globally instead of by `engagementId`, the identifier of an engagement. With one global key, engagements share the same stored state and a later write replaces an earlier one. The guide's fix is to persist and restore state per engagement key, so both saving and loading should use the `engagementId`.